Claude has asked for a `screenshot`, and your own loop, not the tool runner, must reply. With the beta browser toolset in the Anthropic Python and TypeScript SDKs, you hand the `tool_use` block to your driver (the subclass that operates the browser), collect the block that comes back, and send the collected blocks in the following `user` message. Python does this through `browser.tool_result(call)`, and TypeScript through `await browser.toolResult(call)`. Calls that follow a failed call in the same turn are not passed to it.

```python
result = browser.tool_result(call)
results.append(result)
# once every call in the turn has an answer:
messages.append({"role": "user", "content": results})
```